**My self-hosted Claude Code metrics keep mentioning "pool", and I see an ID starting with `ccpool_`. I never created a pool, only an environment. What is it?**

It's your environment. In Claude Code self-hosted environments, a public beta on Team and Enterprise plans, metric series and a few API fields still say `pool` for what is otherwise called an environment. The environment ID is the `pool_id` field, and its value has the form `ccpool_...`, so a `pool` identifier names the environment.

CLI flags and environment variables use the spelling `environment`, as in `--environment-secret-file`. The `pool` spellings of those, such as `--pool-secret-file`, are deprecated but still work.